**How do I get the client side and the server side of a Claude request into a single view?**

*Jumping between two records of the same call is tedious.*

Set up both kinds of OpenTelemetry tracing. When SDK tracing and API tracing run together, a request's SDK spans and API spans land in one trace, the full record of that request.

You have to complete both setups: register a tracer provider in code with the Anthropic SDK, and add a destination in the Claude Console or with the Admin API. The combination requires the Admin permission. Platform support is also limited to the Claude API, Claude Platform on AWS, and Claude Models on Google Cloud (Anthropic managed).